After an evening of comparing animal shelters in Claude, Priya settles on one and types a request to send it fifty dollars. She expects the gift to go through in the same chat where she found the shelter.

The Benevity connector, which gives Claude access to Benevity's nonprofit database on paid Claude plans, supports research only. Donations cannot be made through Claude with it. To give, Priya visits the nonprofit's website directly. The connector does help with that step, because it provides direct website links to organizations: she can ask Claude for the shelter's link, open the site, and make her donation there.